A quick test of temporary AWS credentials against Claude in Amazon Bedrock (`bedrock-mantle`) can be a single cURL command. It posts a JSON body with the model ID, a token limit, and the messages. Three headers set the API version, the content type, and the session token. The access key and secret go in `-u`, and the signing itself comes from `--aws-sigv4`.

```bash
curl https://bedrock-mantle.us-east-1.api.aws/anthropic/v1/messages \
  -H "anthropic-version: 2026-10-21" \
  -H "content-type: application/json" \
  -H "x-amz-security-token: $AWS_SESSION_TOKEN" \
  -u "$AWS_ACCESS_KEY_ID:$AWS_SECRET_ACCESS_KEY" \
  --aws-sigv4 "aws:amz:us-east-1:bedrock-mantle" \
  -d '{"model": "anthropic.claude-opus-5-5", "max_tokens": 1024,
       "messages": [{"role": "user", "content": "Hello, Claude"}]}'
```